Marisol works as a landscape designer and spends most of her week at client properties. She uses Claude at her desk to draft planting plans and client emails, but questions tend to come up while she is standing in someone's yard. Her workaround has been a paper notebook, where she jots each question down to ask Claude that evening.

The Claude mobile apps fit her situation. Claude has an app for iOS and an app for Android, so she can take Claude with her on either platform. Marisol carries an iPhone, which means Claude for iOS is the app for her. Her business partner, Dev, carries an Android phone, and he would use Claude for Android. Neither of them needs to switch phones, because both platforms have a Claude mobile app.